Permanent deletion of media, collections and analysis data is among the actions available to the server behind the VideoDB plugin, as the plugin's listing in the Claude marketplace discloses. The same disclosure covers changing a collection's visibility between public and private, generating playback/download links that can be shared, uploading media, and sending both webhook alerts and feedback. All of these actions are attributed to the VideoDB server.